**160.79.104.0/21 and 153.61.208.0/20 at a glance**

These two IPv4 blocks are Anthropic's outbound ranges:

```text
160.79.104.0/21
153.61.208.0/20
```

Anthropic uses them to send requests to customer systems, for instance a tool call to an MCP server. Your network sees those requests as incoming traffic. An allow rule for the two blocks is needed only where a firewall or IP allowlist limits connections from Anthropic services, such as MCP connectors. Without that kind of restriction, nothing has to be changed.